Someone sending cached Claude prompts through the Batch API might wonder whether the batch discount or the caching rate applies. Both do. The same holds for long context pricing and for data residency: each such modifier is applied together with the caching rate, and neither cancels the other. The caching rates in question are the prompt caching multipliers, which price cache writes at 1.25x or 2x base input, depending on the cache lifetime, and cache reads at a lower multiple that differs by model.